Resending an end customer's entire record isn't needed when only one detail has changed. If a company rebrands, sending the new `name` overwrites the old one on its Claude Platform user profile while the other fields keep their values. Replacement also applies to `access_type` and to each individual field sent in `external_user_details`, such as the account status after you suspend an account. `metadata` differs, since it merges by key. The call that behaves this way is `POST /v1/user_profiles/{id}`.